Revenue & Sales is a section of the Business Pulse report defined by the business-pulse output template in Anthropic's Small Business plugin. It shows 7-day settlements with their percentage change against the prior 7 days, followed by PayPal and Square totals, which are omitted if not connected. Under "Unusual transactions" it lists items by amount, counterparty and status, where the status is failed, pending or large. The template's alternative when nothing qualifies is the line "No unusual transactions this week."